The certificate authority (CA) of an MCP tunnel in Claude Enterprise has an expiry date, and the tunnel stack does not renew it. Once that CA expires, requests through the tunnel fail. Replacing it is your job, and the deadline depends on how the tunnel was deployed: complete the replacement before the expiry date, or more than 90 days ahead of it if you supplied a CA together with its key.